**Withheld turns and unusable keys are reported differently**

Content that the Compliance API does not return from a Claude Enterprise local session can show up in two ways. If the organization's customer-managed encryption key is unusable, the response is 503 Service Unavailable; a reason named `cmek_key_revoked` is reserved for that case and is not returned today, but code should be ready for it. If Anthropic's data-handling policies withhold content, even a single turn in an otherwise captured session, the message comes back as `content_unavailable`. A stored record may therefore exist behind that message's reason, `not_captured`.